**Q: What do I actually get to see when reviewing a submitted skill in Claude?**

In a Claude Team or Enterprise organization, open Organization settings > Plugins & skills and select the "Requests" tab. The list shows who submitted each request, whether it's a skill or a plugin, its security scan result, and its status.

Opening a request shows:

- how the item will be offered
- the scan result
- every file
- for an update, what changed since the currently published version
- up to three possible duplicates, if any, each with a reason and a link

The security scan is an Enterprise feature that runs when Skill and plugin security scanning is enabled.